Reading a logged conversation from a hotel concierge agent, a tester can't tell where the guest stops and Claude begins. The whole exchange shows up as one wall of text, and she suspects that the logging code glued the messages together.

The `/claude-api hillclimb` eval loop in the claude-api skill includes a spot-check for this each round. With the full viewer, `build-report.mjs`, open one transcript in `report.html` and confirm that it renders as distinct turn cards and not a single text blob. With the lite report from `build-report-lite.mjs`, which links to trace files, open one linked file and confirm that it is a JSON list of `{role, content}` turns:

```json
[
  {"role": "user", "content": "Can I check out late?"},
  {"role": "assistant", "content": "Which room are you in?"}
]
```

One transcript is enough for the spot-check, which happens before the report is shared.